Requesting chats, files, projects, users, groups, or roles through the Compliance API fails for a linked Claude Console organization with Enterprise Frontier Safeguards for as long as its Claude Enterprise parent has the Compliance API off. The status code depends on the credential. Because a Console Admin API key can't hold the scopes such endpoints need, that key type is answered with a 403. Switching to a key that does have the right scopes changes the error without removing it: the response becomes a 400, "Compliance API not enabled".